**Design Note: Changing the Grader Midway Through a Hill-Climb**

A hill-climb improves a Claude-powered app against a fixed eval through a series of variants, each compared with the baseline (the starting version). The grader is the yardstick for all of those comparisons, so altering it partway through needs a defined procedure.

**When a change is justified.** A categorization round, which sorts leftover failures by cause, can turn up cases of grader disagreement. Either a response that reads as correct is marked as failing, or the rubric and the prompt want different things. The remedy is a grader fix.

**Scope.** The fix applies to all variants, not just the newest. Each is re-graded in place from the outputs already stored.

**Order of operations.** The old grades must survive long enough to be compared with the new ones. Before overwriting, answer two questions: how many cases changed grade, and did the ranking of variants change?

**Outcomes.**

| After re-grading | Meaning | Action |
|---|---|---|
| Previous best is still best, and its lead over baseline held | Earlier rounds stand | Continue the loop |
| Ranking flipped | Earlier rounds were tuned to the wrong signal | Show a before/after table and propose restarting from baseline |
| Lead over baseline shrank into noise | Earlier rounds were tuned to the wrong signal | Show a before/after table and propose restarting from baseline |

**Record.** The round that uncovered the disagreement stores its per-bucket failure counts in `vN/change.md`, where `vN/` is that round's variant directory and a content diff would normally sit. The grader fix is one of the per-bucket dispatches that follow, alongside whatever the other clusters need.